**Q: I'm writing a merge gate around Claude's Code Review on GitHub. Is checking `normal > 0` in the severity counts enough?**

No. Read the `Claude Code Review` check run's title before the counts:

```bash
gh api repos/OWNER/REPO/check-runs/CHECK_RUN_ID --jq .output.title
```

Then handle these cases in order:

1. If the title starts with `Code review not repeated`, fail the job. Code Review kept an earlier result whose Important findings are still open, and the check run omits the severity line, the HTML comment that holds the counts.
2. If the title ends with `no new changes`, pass without reading the counts.
3. If `normal`, the count of Important findings, is above zero, fail the job.

If the severity line is missing after those checks, treat it as no verdict rather than as zero findings.